# The List Deployments endpoint in Claude Managed Agents

Managed Agents is a beta of the Claude API, and one of its resources is the deployment. The operation that enumerates deployments is List Deployments, reached at `GET /v1/deployments`. Its results arrive in pages, and the documented example requests carry `anthropic-beta: managed-agents-2026-04-01`.

## Request headers

The endpoint defines three headers, each of them optional:

| Header | Type |
|---|---|
| `anthropic-version` | string |
| `anthropic-beta` | array of beta names |
| `anthropic-workspace-id` | string |

## The response envelope

A response has two top-level members. The first, `data`, is an array whose elements are `BetaManagedAgentsDeployment` objects. The second, `next_page`, is a cursor that points to the following page of results, and its value is null once nothing remains. A cursor is opaque, which means that a client hands it back unchanged through the `page` query parameter and does not interpret it.

## What one deployment contains

The deployment in the example 200 response shows these fields, grouped here for study:

- **Identity:** `id` (it begins with `depl_`), `type` (the value `"deployment"`), `name`, `description` and `metadata`.
- **What runs and where:** `agent` (an object with `id`, `type` and `version`), `environment_id`, `initial_events`, `resources`, `vault_ids` and `async_tools`.
- **Timing and spending:** `schedule` and `budget`.
- **State:** `status`, `paused_reason` and `archived_at`.
- **Timestamps:** `created_at` and `updated_at`.

In that example, `status` is `"active"`, both `paused_reason` and `archived_at` are null, and `agent` points to `agent_011CZkYpogX7uDKUyvBTophP` at `version` 1.